**The weekly handoff in Anthropic's On-Call Kit**

Anthropic's On-Call Kit (GitHub repository anthropics/oncall-kit) is a reference implementation, not maintained and not accepting contributions, that puts Claude in a team's incident channel. Its jobs are defined by skills, which are markdown instruction files that each tell Claude how to do one thing. The `handoff` skill, stored at `skills/handoff/SKILL.md`, covers the weekly on-call handoff: everything the incoming on-call needs, ready for triage, posted to the channel at the shift boundary. It is used when the weekly routine fires, and also when a person asks for a handoff, a shift summary, or to "catch the next on-call up".

The skill starts from an assumption about its reader. The incoming on-call missed everything, so the handoff is that person's entire context for the week. The standing rules in the kit's `CLAUDE.md` apply, and rules 10 and 11 apply especially: write for a fresh reader, and lead with what to do. The document has to arrive as work the reader can start. An account of "here's what happened" that lacks "start here" is, in the skill's terms, a diary and not a handoff.

What gets posted is a channel message with the full doc attached or linked. The message template runs through an Exec summary (incident and page counts, plus anything systemic in one clause), On-call health, Intake health, Watch this week, Start here, and a Full doc link. That last line also sends newcomers to `ONBOARD.md`, which explains how to read a diagnosis, challenge one, or silence a routine.

Tone and length are governed too. A preventable repeat is written plainly and never softened. When the week was quiet, Claude is told to say so in two lines and stop, on the reasoning that padding a quiet week erodes trust in loud ones.